Only one backend engineer works at a small writing-tools startup, and she is booked for a month tagging each customer's Claude API requests. The founder wants to offer customers a no-retention option and has parked that work until she finishes.

There is no need to wait. Setting up user profiles, which let Anthropic tell each end customer's traffic apart, has up to three steps. The first is creating a profile per end customer and sending its ID on every request for them. The second is checking that their requests carry an ID. The third applies if the startup offers end customers zero data retention (ZDR) in promptable offerings on certain models: accept terms that cover their traffic, then check which end customers are eligible and split traffic into workspaces. That third step can start before the other two are finished.